Other organizations can't use an extension that a Team or Enterprise plan Owner uploads as a .mcpb (MCP Bundle) file and allowlists for their own team in Claude Desktop. Its scope is limited to the specific organization whose desktop extension allowlist it was added to. This scoping applies to custom desktop extensions, the ones listed under Custom team extensions in Organization settings > Connectors > Desktop.